**Stepping in before a session changes model**

A team may want to refuse a change of model, ask for confirmation first, or display the cost of switching before it goes through. Claude Code offers a point for this between the moment a user or client requests the switch and the moment it takes effect. The hook event at that point is named PreModelSwitch, and it needs version v2.1.251 of Claude Code or a newer one.